Grant writers paste their notes into a web form, and the Rust backend saves the text to a temporary file only so that it can upload that file to the Claude API, the same way it uploads funder guidelines stored as PDFs.

The temporary file is unnecessary. In the Anthropic Rust SDK (in beta), an `Upload` can be built from disk or straight from memory. `Upload::from_path()` takes a path and is awaited. `Upload::from_bytes()` takes the content and a file name. Both are followed by `content_type()`.

```rust
// Guidelines on disk
let upload = Upload::from_path("guidelines.pdf")
    .await?
    .content_type("application/pdf");
let guidelines = client.files().upload(upload).await?;

// Pasted notes in memory
let upload = Upload::from_bytes("Budget covers two field trips.", "notes.txt")
    .content_type("text/plain");
let notes = client.files().upload(upload).await?;
```

Whichever way it was built, `client.files().upload(upload)` sends it.